**Writing tests for my Claude memory handler. Expected result for `view /memories` against an empty store: error or success?**

Success. The memory tool has Claude check its memory directory before starting a task, so a `view` of `/memories` can arrive when nothing is stored yet, and that case is not an error.

`BetaLocalFilesystemMemoryTool`, the local-filesystem implementation in Anthropic's Python and TypeScript SDKs, gives you a reference to test against. It creates the memory root ahead of Claude's first call, then replies with the directory-list header and a single size-and-path line for the empty directory itself:

```text
Here're the files and directories up to 2 levels deep in /memories, excluding hidden items and node_modules:
{size}\t/memories
```

The `\t` marks a tab character between the size and the path.